**We keep revising our business glossary. Does DataHub's MCP server have anything for creating terms and handling versions of them?**

It does. The DataHub plugin in the Claude marketplace lists five glossary tools on its MCP server. Two concern new terms: create_glossary_term and propose_create_glossary_term. Three concern versions: create_glossary_term_version, get_glossary_term_versions and compare_glossary_term_versions. Glossary terms matter elsewhere in the server as well, since DataHub says it surfaces business definitions and vocabularies to AI agents and can apply glossary terms at scale.